Noor's teammate has pinged her for approval on a pull request that touches their data-import scripts. She usually skims the diff in the browser between her own tasks and hopes she hasn't overlooked anything. She wants a fast second reader, both for this request and for her own half-finished edits.

The `/code-review` command in Claude Code covers both jobs. It runs locally in her session, takes seconds to a few minutes, and counts toward normal usage. While writing her own code, she runs `/code-review` for fast feedback on her working diff. For her teammate's work, she passes the PR number to the same command and reads the results before approving.

The cloud-based `/code-review ultra`, a research preview feature called ultrareview, is a separate and deeper option intended for substantial changes that are about to merge.